A systems engineer is writing an inventory script for a mix of Macs and Windows PCs, and needs to know where Cowork leaves its files. On some Windows machines the first path he tried came up empty.

Cowork (local mode), which runs in Claude Desktop on the member's computer, keeps most of its data in the Claude Desktop data folder. Its location depends on the operating system:

```
macOS:
~/Library/Application Support/Claude

Windows:
%APPDATA%\Claude

Windows, installer downloaded from Anthropic:
%LOCALAPPDATA%\Packages\Claude_pzs8sxrjxfjjc\LocalCache\Roaming\Claude
```

On Windows, the script should check both paths for a `local-agent-mode-sessions` folder, which holds the task folders and the data Cowork keeps between tasks. Some Cowork data lives elsewhere: the Cowork files folder, `~/Claude` by default, and any folders a member connects to a task.